Kenji's reconciliation script at a shipping insurer raised an alarm: November's Claude Enterprise total, fetched in late December, exceeded the figure stored in his database at the start of the month. He drafted a message asking about a billing error.

The difference has a documented cause. On December 22, 2026, Claude Enterprise cost and usage reports, available through the Usage and Cost Analytics API and the Claude Enterprise Analytics API, began showing some costs during the month instead of after it closes. These aren't new charges. Because of the timing change, totals for November and December 2026 can be higher than in reports saved earlier.

The fix is a refresh. Kenji should request both months again and replace his saved rows with the new results, rather than appending them or keeping the older figures.